How much stock is on hand, how many days of cover remain and when a stockout will come are questions that TrueGradient inventory-optimization data can answer. So are questions about total inventory, safety stock, excess, reorder plans, and reorder points and quantities. The TrueGradient Planning Analysis plugin for Claude handles them through a skill named `truegradient-supply-inventory`.